**Q: A colleague told me Claude Code scheduled runs are never returned by the Compliance API, so I can hard-code that assumption into our exporter. True?**

"Never" is too strong. The remote session list, the Compliance API's list of remote sessions for Claude Enterprise organizations, leaves out most runs of Claude Code cloud scheduled tasks. It can return a run when that run belongs to a project in the new projects experience.

Write the exporter so that such a run is accepted as a valid result when it appears. Avoid the opposite assumption too: seeing one project-linked run in the list doesn't mean that you have the runs of your users' other Claude Code cloud scheduled tasks, since most of those stay absent.